Porting workspace administration code between Anthropic SDK languages means adjusting how you reach the Admin API workspace endpoints. In PHP, the path is written with arrows: `$client->organization->workspaces`. Rust and Java chain method calls, giving `client.organization().workspaces()`. Go and C# capitalize the names, as in `client.Organization.Workspaces`. Each is a language-specific spelling of the general form, which is also the one Python uses: `client.organization.workspaces`.